Port 18670 on `127.0.0.1`, the loopback of the Docker Desktop Linux VM, is where the Dockerized NVIDIA OpenShell gateway runs in the openshell-policy quickstart from Anthropic's claude-quickstarts repository. `make gateway-up` puts it there and also registers it for the OpenShell CLI. The gateway requires mTLS, and its CA, server certificate, client certificate and JWT key are produced one step earlier by `make pki`.

```sh
make pki                       # the gateway's CA, server and client certificates, JWT key
make gateway-up                # the gateway on 127.0.0.1:18670 (VM loopback); registers it for the CLI
```